An accounts payable supervisor approves expense claims all month. She likes the idea of an agent handling the obvious ones, provided the doubtful ones still reach a person, and she asks a developer to show her a working example.

The developer can run `CMA_gate_human_in_the_loop.py`, a Claude Managed Agents notebook in Anthropic's claude-cookbooks repository. It shows human-in-the-loop approval lanes built with custom tools and runs in about 3 minutes.

Its inputs are in the `gate/` directory of `managed_agents/example_data/`: a `policy.yaml` describing approval rules, and twelve sample receipts that exercise every branch of that policy. Some receipts are clean approves and some are clean rejects. A couple are genuinely ambiguous, and the notebook's agent should escalate those rather than guess. Those ambiguous receipts are the ones that bear on the supervisor's question.